The untitled single-select enum is the one form that SEP-1330, a Model Context Protocol (MCP) proposal created 2025-08-11, marked as "No change". It lets a user in an elicitation pick one value from a plain `enum` list, with `type` set to `"string"` and `default` given as one of the listed strings.

```json
{
  "type": "string",
  "title": "Color Selection",
  "description": "Choose your favorite color",
  "enum": ["Red", "Green", "Blue"],
  "default": "Green"
}
```

SEP-1330 is a Final, historical document; the current MCP specification holds the authoritative requirements.